**The prerequisite for syncing plugins from GitLab**

Before a claude.ai organization can sync a plugin marketplace hosted on a self-managed GitLab instance or gitlab.com, Claude needs an access token for that host. Someone with the Owner role supplies it under **Git providers** in **Organization settings**. The entry created there serves plugin marketplace sync and nothing else, and the feature is in public beta. It is called a GitLab configuration.